**Q: We route traffic to both Claude Opus 5.6 and Claude Sonnet 5.6. Any model-specific wording traps when we add instructions mid-conversation?**

There is one for each model.

With Claude Opus 5.6, watch decisions and handoff notes that come after tool results. The model might ignore such a note unless it starts with a line that introduces it, so open with that line and then give the decision.

With Claude Sonnet 5.6, watch questions where you want only a number back. Put your instruction before the question in the user message. If the instruction doesn't come first, the model might miscalculate.

Both are possible failures rather than certain ones, and each is tied to the model named. On either model, new text still goes at the end of the conversation so that preserved thinking stays valid.